**Where to find an event's type in a raw Managed Agents stream**

A handler that dispatches on event type has two places to look when it reads the server-sent events (SSE) stream of a Claude Managed Agents session (beta header `anthropic-beta: managed-agents-2026-04-01`). Here is one streamed event:

```
event: agent.message
data: {"type":"agent.message","id":"sevt_...","content":[{"type":"text","text":"I'll review..."}],"processed_at":"..."}
```

A script that forwards only the JSON payload still knows what kind of event it has, because the name is inside the object. The two locations are the `event:` line and the top-level `type` field of the `data:` JSON.